A data engineer named Tomasz watched his log closely during a failed run. The agent appeared to deliver a complete, well-formed answer, and yet the job ended with `error_max_structured_output_retries`. He can't find a single field that broke the rules, and he suspects his logging.

His logging may be fine. With structured outputs in the Claude Agent SDK, the feature that validates an agent's final answer against a JSON Schema, that error doesn't always come from validation. A model fallback can retract an output mid-stream even after it was completed. When no retry replaces the retracted output, the run finishes with the very same `error_max_structured_output_retries` subtype that repeated schema mismatches produce. To learn which case he hit, Tomasz inspects the `errors` list on the error result message. He should also take data from `structured_output` on the result message and not from an earlier `StructuredOutput` `tool_use` block.